Kwame builds internal tooling for a media company's engineers. He has been opening a browser tab several times a day to see whether new vulnerabilities were reported, then copying them by hand into his team's own tracker.

Claude Security, in beta for users on Claude Enterprise plans, offers ways to integrate with a workflow like his. The Claude Security API lets him read and resolve findings, the individual vulnerability reports, from his own tooling. The Claude Security connector, which uses MCP, lets him read and resolve findings in Claude and in Claude Code. For the repeated checking, a webhook can notify him when a new finding is added. Kwame can rely on the webhook to learn about new findings and use the API or the connector to read and resolve them.